Gustavo manages the catalog for a company that sells garden tools on Amazon, and he is about to add a new product line. Before anything is written to a listing, he wants to know which rules, if any, apply to it.

In the Amazon Selling Partner plugin, a beta Claude marketplace plugin that connects an Amazon Seller Central account to Claude, the `listing-compliance` skill does this check. The plugin's listing calls it a "Pre-flight compliance gate before any listing write," meaning it comes ahead of any write to a listing.

The skill identifies which Amazon listing requirements and regulatory requirements apply. The ones named in its description are FDA, EPA, CPSC, FCC, FTC, disclosures, GTIN and category gating. Since the gate sits before the write, Gustavo learns which of these requirements bear on his new products ahead of the change to his listings.